`change.patch` holds the actual diff applied to the codebase in one round of eval hill-climbing, the process of repeatedly editing a Claude-powered app and rerunning a fixed eval. Its companion, `change.md`, comes from the analyzer that proposed the edit and explains what changed that round and why. Both are stored in the round's `vN/` directory:

```
v1/
  change.md
  change.patch
```